# Runbook: Onboarding a New Tenant to a Skills-Based Product

This runbook covers a multitenant product built on the Claude Skills API. A custom Agent Skill is a folder of instructions, scripts and resources that you upload to extend Claude's capabilities. The workspace is the isolation boundary for custom Skills.

**1. Create a workspace for the tenant.** One workspace per tenant gives that tenant's Skills hard isolation from all other tenants. Track the count, because an organization can have up to 1,000 workspaces by default. Contact your account team if tenant isolation requires more.

**2. Keep tenant Skills out of the Default Workspace.** Every service account can use it, as can every user whose organization role allows API access, in addition to any workspace they were added to.

**3. Check cloud IAM where it applies.** On two platforms, the cloud provider's IAM controls workspace access, so review those rules before relying on workspaces to separate tenants:

- Claude Platform on AWS: an IAM policy can name a workspace to grant or deny access.
- Claude Models on Google Cloud (Anthropic managed): an IAM role spans every workspace in the project, so workspaces in one project don't limit who can read, use or manage their resources.

**4. Upload the tenant's Skill directory.** Use `files_from_dir()` in the Python SDK, `Upload::from_dir()` in the Rust SDK, or `ant apply` in the CLI.

**5. Confirm what the workspace offers.** With a key scoped to the tenant's workspace, run this Python SDK code:

```python
client = anthropic.Anthropic()

for skill in client.skills.list():
    print(f"{skill.id}: {skill.display_name} (source: {skill.source.type})")
```

The output includes Anthropic pre-built Skills alongside custom ones. To see only the uploads, call `client.skills.list(source="custom")`.